Arjun coordinates his company's contributions to the Model Context Protocol (MCP). He sees that the release-cycle proposal is marked Accepted and wants to know what must still happen before it is complete.

MCP SEP-3398 (Release Cycle Updates, accepted 2026-10-14) lists the work required before it reaches Final status:

1. Update the SEP guidelines and Working Group guidance on sponsorship, upstream submission, review scheduling, voting and transition handling.
2. Publish release-cycle documentation and the first calendar, with exact UTC deadlines and review meetings.
3. Set up the public SEP review queue at voting.modelcontextprotocol.io/p/seps, publish the SDK readiness summary, assign their maintainers, and record the initial release-manager appointments.
4. Publish a release checklist covering freeze scope, emergency approvals, SDK milestones, publication and handoff.

Links to the documentation changes, calendar, queue and assignments are to be added to SEP-3398 as they become available, so Arjun can track progress there.